**Ten or more hooks, or several teams owning events**

A Claude Code plugin with 10+ hooks is a candidate for keeping one file per event type and merging them into `hooks.json` with a build script. The same holds when different teams look after different events, such as PreToolUse and Stop, or when hook configurations have become complex. For these cases the plugin-structure skill, part of the plugin-dev plugin in anthropics/claude-plugins-official, recommends the pattern named event-based organization.